A platform administrator has been asked to create the identity that will post approval results for her team's repository, and she needs to know what permissions it takes and where its credentials live.

For the hard gate in Anthropic's pr-review-crew quickstart, which moves the check `review-crew / people` to your own GitHub App, she makes an App with two permissions, checks write and pull requests read, and installs it. Its details then go in three places:

| Value | Where it goes |
| :- | :- |
| App id | secret `CREW_APP_ID` |
| App key | secret `CREW_APP_KEY` |
| App slug | variable `CREW_APP_SLUG` |

Both secrets belong to an environment named `crew-gate`, and only the default branch may use that environment. The gate workflow, `gate.yml`, itself runs from the default branch.